`deployment.paused` and `deployment.unpaused` are a pair of Claude Managed Agents webhooks that track whether a scheduled deployment's schedule is active. The first fires for a pause you request, and also for an automatic pause after a scheduled run fails with a non-recoverable error: an archived subagent, an archived environment or a missing environment. Recoverable failures, rate limits among them, do not cause an automatic pause. The second fires when the deployment is unpaused and its schedule resumes.